# Reference: the tools in Morningstar Credit Analytics

The Morningstar Credit Analytics connector for Claude lists 22 tools in its Claude marketplace entry. A tool here is a named function that the connector makes available to Claude. The listing gives the names in a single list, and the names fall into five families by the word they share.

| Family | Count | Tool names |
|---|---|---|
| Deal | 10 | `DealSearch`, `DealDetail`, `DealLoans`, `DealBonds`, `DealTopLoansSummary`, `DealLossForecast`, `DealCommentary`, `DealNoteworthyMetrics`, `DealBreakdowns`, `DealSurveillanceDashboardUi` |
| Loan | 3 | `LoanSearch`, `LoanDetails`, `LoanModeUi` |
| Newsflash | 2 | `get_newsflash_for_loan`, `newsflash_search` |
| Explorer | 3 | `explorer_filters_get`, `explorer_filter_options_get`, `explorer_search` |
| Portfolio | 4 | `Portfolios`, `PortfolioIntelligenceData`, `PortfolioIntelligenceUi`, `Morningstar-portfolio-analysis-tool` |

Several spelling details are easy to get wrong. The deal family uses the singular `DealDetail`, while the loan family uses the plural `LoanDetails`. In the same way, `explorer_filters_get` has a plural "filters," and `explorer_filter_options_get` has a singular "filter."

Three naming styles appear side by side. Deal and loan tools use capitalized words joined without separators. Newsflash and explorer tools use lowercase words joined by underscores. One portfolio tool, `Morningstar-portfolio-analysis-tool`, is the only name written with hyphens and the only one that includes the company's name.

Three names end in `Ui`, one each in the deal, loan and portfolio families: `DealSurveillanceDashboardUi`, `LoanModeUi` and `PortfolioIntelligenceUi`.